What does an Anthropic federation rule match in order to recognize a SPIFFE workload calling the Claude API? It matches the workload's SPIFFE ID, the stable identity URI made of a trust domain and a path: `spiffe://<trust-domain>/<path>`. A workload in the trust domain `prod.example.com`, for example, has an ID beginning `spiffe://prod.example.com`. In the JWT-SVID that the workload presents under Workload Identity Federation, a signed JSON Web Token, this ID appears as the `sub` claim.